**`content_unavailable` records stay in the transcript**

`content_unavailable` is the `provenance.type` of a Compliance API local session message (Claude Enterprise) whose content cannot be returned. Its `content` is an empty array, and `provenance.reason` gives the cause: `not_captured`, `client_aborted`, `retention_elapsed`, `oversize` (a single message above the per-message size bound) or `cmek_key_revoked`, which is reserved. Handle the record as a turn that is present but unavailable rather than as a missing one. Code should also accept `provenance` types and reasons that it has never seen.